Local session retention in the Compliance API defaults to 6 years, with the data held by Anthropic. Two conditions replace that default for a Claude Enterprise organization: a custom conversation retention period, when a finite one is set, and HIPAA readiness, under which the period is 30 days. Local sessions are those run on users' machines. Remote sessions, which run in the cloud, are held by Anthropic too, but no default period exists for them. OpenTelemetry logging data from Cowork and Claude Code sits on your infrastructure and follows your policies.